**Two copies of the Claude Code HIPAA settings file on Windows**

Windows deployments of the Claude Code HIPAA settings example need two copies of the settings file. The complete file goes inside a WSL2 distribution, where the terminal runs. A version lacking the `sandbox` block goes to `C:\Program Files\ClaudeCode\managed-settings.json` for the Code tab and Cowork. The split exists because native Windows and WSL1 can't run the Claude Code sandbox, and there Claude Code quits at startup under the example's `sandbox.failIfUnavailable` key.